**Where `last_error` moved on telemetry destinations (C#)**

C# code that looked for `last_success_at`, `last_error` or `last_error_at` directly under a telemetry destination's `delivery_health` has to read them one level deeper, under `delivery_health.traces`. Code that took `id` from the delete response has to switch to `telemetry_destination_id`. Both adjustments follow from the removal of deprecated fields from the beta telemetry destinations resource, which left it matching the generally available API and no longer sending a beta value by default. That removal, together with support for telemetry destinations outside beta, came on 2026-12-16 in Anthropic C# SDK 13.22.0.